**Q: Does Cowork need the Chrome extension to look things up on websites, or is there another way? Asking for our Team org.**

The extension is one of two options. In Claude Cowork, Claude can use the web through a browser built into the Claude Desktop app, or through the user's own Chrome browser by way of the Claude in Chrome extension. A Team or Enterprise organization can enable either one, both, or neither. Each has its own requirement: the built-in browser works only while the Claude Desktop app is open and online, and Claude in Chrome needs the extension installed in the user's browser.